Celeste edits a podcast on her Mac and already lets Claude Code update the show's website in Chrome. Now she wants it to click through the export settings in her desktop audio editor, a program that has no web version, and she has been doing those clicks by hand.

Claude Code's Chrome integration is the wrong tool here. It works through the Claude in Chrome extension and handles browser tasks such as testing web apps, filling forms and extracting data from web pages. Her audio editor runs outside the browser.

The feature that fits is computer use in Claude Code, which controls native macOS apps when a task can't be done in a browser. Celeste can keep the Chrome integration for the website updates and turn to computer use for the work inside her Mac application.